**What comes before joining a meeting in a Zoom Electron integration**

Before an Electron app joins or starts a Zoom meeting through the meeting service, it should already have initialized the SDK and authenticated. Initialization of the SDK wrapper, described as the `zoom_sdk` level init, opens the sequence. Next, the auth service authenticates the app using an SDK JWT, a JSON Web Token. Both steps head the Electron Meeting SDK "Lifecycle Workflow" in Zoom's partner-built plugin for Claude, which places the join or start call at step four.